The Binder Gauntlet quickstart, written for Anthropic's Claude Code skill for miniprotein binder design, prepares a first run with four terminal lines. They clone the life sciences repository to `~/life-sciences`, create and enter a working folder called `~/binder-run`, fetch the public sample target, and copy the example tools file into the folder as `TOOLS.md`:

```bash
git clone https://github.com/anthropics/life-sciences ~/life-sciences
mkdir ~/binder-run && cd ~/binder-run
sh ~/life-sciences/binder-gauntlet/sample/fetch-sample.sh
cp ~/life-sciences/binder-gauntlet/TOOLS.md.example TOOLS.md
```